Tomás is building a parts finder for a bicycle repair chain. His plan is to keep a spreadsheet that maps each search-result ID back to its product text, because Claude needs readable descriptions to answer from.

The Claude Cookbook recipe "Retrieval-augmented generation using Pinecone" (February 18, 2024, Python) gets the text from Pinecone itself. When vectors are upserted (uploaded to the index), each one is paired with a metadata dictionary holding the original description:

```python
metadata_batch = [{"description": description} for description in descriptions_batch]
to_upsert = list(zip(ids_batch, embeds, metadata_batch, strict=False))
index.upsert(vectors=to_upsert)
```

Searches then ask for that metadata:

```python
results = index.query(vector=question_embed.embeddings, top_k=5, include_metadata=True)
```

Every match includes a `metadata` dictionary whose `description` field holds the text stored at upsert. The recipe reads it with `search_result["metadata"]["description"]`, which Tomás can use instead of his spreadsheet.